# How to tell Claude that your harness compacts context

An agent harness is the program that runs Claude in a loop, executes its tools and manages its conversation. Some harnesses, Claude Code among them, compact the context or let Claude save it to external files. Unless the prompt mentions this, Claude might sometimes try to bring its work to a close as the context limit approaches.

**Step 1: State three things in the prompt.** Context is compacted automatically, tasks should not end early over token budget concerns, and progress should be saved before the window refreshes.

```text
Your context window will be automatically compacted as it approaches its limit, allowing
you to continue working indefinitely from where you left off. Therefore, do not stop
tasks early due to token budget concerns. As you approach your token budget limit, save
your current progress and state to memory before the context window refreshes.
```

**Step 2: Check whether your model has context awareness.** A context-aware model tracks its remaining context window, called its token budget, through the whole conversation and manages tasks against the space left. Claude Haiku 4.5 and Claude Sonnet 4.5 are the only two models with this feature.

**Step 3: Check availability.** Anthropic-operated platforms have retired Claude Sonnet 4.5. Partner-operated platforms follow retirement schedules of their own, so confirm the status with the platform you use.

**Step 4: Consider the memory tool.** The prompt asks Claude to save progress to memory. The memory tool pairs well with context awareness for managing the transition from one context window to the next.